# The life of a session volume in self-hosted Claude Managed Agents

On Kubernetes, a self-hosted Claude Managed Agents session keeps its files in `/workspace`. Under the chart's defaults, that directory is backed by a 10 GiB volume belonging to the session. The sandbox pod that runs the agent's tools can disappear without taking the volume along, which is how the next message to the session finds earlier files in place.

Cleanup falls to the dispatcher, the component that polls the server for work and assigns each session a sandbox pod. Four events lead it to remove a volume:

- **Archiving.** This is the way to free one particular session's volume. Archive once the turn has ended, and the volume is usually gone in about 5 minutes.
- **A session-ending error.** Removal usually follows in about 5 minutes here too.
- **Deleting the session.** This path is slower, usually finishing within 20 minutes.
- **Idle time.** When `dispatcher.retentionDays` is set in `cma-values.yaml`, a volume becomes eligible once the sandbox has been stopped for that number of days. This covers sessions that nobody archives. The default of `0` disables it.

A session that loses its volume to idle time can still get another sandbox. That sandbox finds none of the session's earlier files in `/workspace`, only fresh clones of its repositories.

Two conditions limit all of this. First, the dispatcher depends on the server: during a period when the server is unreachable, or is rejecting the dispatcher's environment key, no volumes are freed. Second, the storage class decides what happens to the underlying disk. With a reclaim policy of `Retain`, the disk and the files on it persist through every kind of deletion, an uninstall included.